**Avoiding guessed field names when editing Daily brief resources**

Field names in the resource files of the Daily brief quickstart (anthropics/claude-quickstarts) should be checked against a reference and never guessed. The project's CLAUDE.md gives Claude this instruction for setup and debugging requests, and treats the Managed Agents reference on deployments, memory stores, vaults, webhooks and permission policies as authoritative for every edit. To load that reference, Claude is told to begin by invoking `/claude-api`.